**`source_system` in the claude-for-manufacturing downtime record**

`source_system` is a required string field in the downtime record of the claude-for-manufacturing plugin. A record that comes out of a diagnosis by the `breakdown-diagnosis` skill carries the value `breakdown_diagnosis`. Rows that come from an export carry `mes_export` or `historian_export` instead. In the contract's worked example of a diagnosed spindle failure, the line reads:

```yaml
source_system: breakdown_diagnosis
```